An outreach specialist for a clinical research unit has not yet settled which newspaper or which websites will run the trial's advertisements, and he worries that the protocol can't be finished until he does. The NIH/FDA protocol template included in Anthropic's Clinical Trial Protocol skill, in the anthropics/healthcare GitHub repository, removes that obstacle. Section 5.5, "Strategies for Recruitment and Retention," suggests listing the types of recruitment strategies planned, and gives patient advocacy groups, national newspaper, local flyers and social media as examples. It adds that "specific names of where advertisements may be planned are not needed." He can write that the trial will recruit through patient advocacy groups, local flyers and social media without naming any outlet. That list may go in Section 5.5 or in the manual of procedures (MOP).